**Can an approval I haven't given slow down unrelated calls?**

*Bit of a ramble, but I left one confirmation pending over lunch, and other scripts seemed sluggish. Claude Managed Agents, async tools.*

It's possible. Under async tools (beta, header `managed-agents-2026-04-01`), the server can delay a script's call while other calls wait on you, and equally while other calls run. The agent's own activity is another cause: a call can be delayed while the agent responds, lists the thread's scripts, or ends one of them.

A separate mechanism affects whole scripts. The server can pause scripts while the agent has a lot of unread output. Your pending confirmation is therefore one candidate among several, so check for running calls, agent activity, and output-heavy scripts too.